Swapping the KMS key on an Amazon S3 bucket that serves as customer-owned storage ends with a fresh registration and activation of that bucket. For Enterprise Frontier Safeguards (beta) on Claude Platform, with IAM roles you built using your own tooling, that final step comes only after three updates in AWS: role access to the new key, the new key's policy, and the bucket's default encryption. Before any of those, remove the old registration. In Admin API terms, step one is to delete the External Storage.